Claude Commerce Agents, published in the GitHub repository anthropics/commerce-agents, is a pair of commerce agents built on Claude. The first is a shopping agent, which a business embeds in its own app for customers to use. The second is a merchant agent, which the staff of that business use to run the back office. The two roles therefore face different people: buyers on one side, employees on the other.